Zero data retention (ZDR) eligibility on Claude Platform extends to the feature that lets Claude reason through a problem before answering. One exception to check is Covered Models, to which restrictions apply. The release status of this feature is stable, not beta. Both facts, the stable status and the qualified ZDR eligibility, describe Claude's thinking feature.